**Q: Can Claude Code's Grep tool stick to just my Python files, and can it find something that spans several lines?**

It can do both. Claude narrows a content search in one of two ways. The `glob` parameter filters by file, as with `**/*.tsx`, and the `type` parameter filters by language, as with `py` or `rust`. For Python only, `type` set to `py` does the job.

Patterns match inside a single line unless Claude says otherwise. To match across line boundaries, it sets:

```
multiline: true
```

These parameters belong to the Grep tool itself. On macOS, Linux, and WSL that tool is absent by default, and naming `Grep` in `--tools` or `--allowedTools` at session start brings it back.